**Reading JSON and working with arrays in PostgreSQL**

Whether a PostgreSQL query gets text or JSON back depends on the operator. `data->>'key'` yields text, `data->'nested'->'key'` yields JSON, and `data#>>'{path,to,key}'` yields text from a nested path. For arrays, the operations are `ARRAY_AGG(column)`, `ANY(array_column)` and `array_column @> ARRAY['value']`. Strings are joined as `first_name || ' ' || last_name` or `CONCAT(first_name, ' ', last_name)`, and `SPLIT_PART(str, delimiter, position)` splits them. This syntax is what the sql-queries skill lists for PostgreSQL in the Data Analyst plugin of Anthropic's knowledge-work-plugins repository.